# Listing Groups Through the Claude API's Compliance Endpoints

The Claude API includes an endpoint named List Compliance Groups, which returns groups as a list. A client reaches it by sending a `GET` request to the path `/v1/compliance/groups`, so the full address is `https://api.anthropic.com/v1/compliance/groups`.

None of the endpoint's query parameters is mandatory. There are three of them, called `limit`, `name_prefix` and `page`, and a request that leaves out all three is valid.

The response is a JSON object with three fields at the top level. The groups themselves arrive in `data`, an array of objects. Beside it sit `has_more`, a boolean, and `next_page`, which is either a string or null.

Every element of `data` describes one group through seven fields: `id`, `created_at`, `description`, `name`, `roles`, `source_type` and `updated_at`. The `id` is the group's identifier, a string in the form of a tagged ID such as `rbac_group_012rppKaSVsmTo6NqRDXQXNF`. A successful (200) response that holds one group looks like this:

```json
{
  "data": [
    {
      "id": "rbac_group_012rppKaSVsmTo6NqRDXQXNF",
      "created_at": "2025-03-12T18:22:41.123456Z",
      "description": "All members of the engineering organization",
      "name": "Engineering Team",
      "roles": [
        "rbac_role_01SGBg3kEnZrdsVR2QmyJbvD",
        "rbac_role_01HtCd4mFoAseWS3RnzKcwE7"
      ],
      "source_type": "scim",
      "updated_at": "2025-03-14T09:05:17.456789Z"
    }
  ],
  "has_more": true,
  "next_page": "cGFnZV90b2tlbl9leGFtcGxlXzE3MzQ1Njc4OTA="
}
```

The nesting matters when reading this object. A group's name or identifier is found inside an element of `data`, whereas `has_more` and `next_page` describe the result set as a whole and appear once per response.